While reviewing a pull request, Jonas notices that a colleague built the Claude Platform on AWS version of a key-registration call by copying the `api.anthropic.com` version and changing only the host and the credentials. Nothing in the new request says which workspace it comes from.

One header is missing. Anthropic's Claude Platform on AWS sample for the beta Create External Key endpoint (`POST /v1/organizations/external_keys`) identifies the workspace this way:

```bash
-H "anthropic-workspace-id: $ANTHROPIC_AWS_WORKSPACE_ID"
```

The omission is understandable, since the samples for `api.anthropic.com` and for Google Cloud (Anthropic managed) don't send `anthropic-workspace-id`. Jonas asks for the line to be added next to the SigV4 signing options and `x-amz-security-token`. The object that the call creates, an external key config recording a KMS key for encrypting workspace data, is still scoped to the organization, and workspaces attach to it.